**Beginner here. When someone clicks "refresh" in my app, Claude Fable 5.2 must call my `get_weather` tool right then. Forcing it gives a 400. Where do I put the instruction?**

Put it in a mid-conversation system message, a `role: "system"` message appended after the latest `user` turn. Check that your platform supports these messages first. The text should name the tool, state that the call is required for this turn, and tell Claude to open its response with it. For example:

```text
A call to get_weather is required for this turn. Open your response with that call.
```

Leave `tool_choice` at `auto`. Since you append rather than edit, earlier turns are unchanged, and their prompt cache hits and thinking blocks stay valid.